Last week's agent run for a brewery's batch-planning tool left one question open, and a developer hopes to ask it in the same conversation. He attaches from his terminal and finds that he can't send anything.

The explanation is the state of the Claude Managed Agents session. `ant beta:sessions connect`, in `ant` CLI version 1.32.0 or later, normally lets a developer steer from the terminal view by sending a message, interrupting the agent, or allowing or denying a tool call. If the session is `terminated` or deleted, the view is read-only instead. His session is `terminated`, so the command he ran is fine:

```bash
ant beta:sessions connect sesn_011CZkZAtmR3yMPDzynEDxu7
```

The view is there for reading only, and his follow-up question about the batch plan can't be sent through it.